Students at a language school complain that the class dashboard shows a finished lesson as live again. Mei, the developer, discovers that a notification about the lesson starting was processed after the one about it finishing.

This is an out-of-order webhook event, and the Zoom plugin's reference "Distributed Meeting Creation and Event Processing with Fallbacks" (`partner-built/zoom-plugin` in anthropics/knowledge-work-plugins) lists two distributed state rules that address it. The first recommends persisting `last_seen_event_ts` and the status transitions of each meeting, so that out-of-order events can be handled. The second recommends adding monotonic transition guards, which are checks that stop a status from moving backward. The reference's own example is "do not move `ended -> in_progress`". With that guard in place, Mei's late event would not change a lesson from `ended` back to `in_progress`.